A technology reporter is writing about whether companies that make coding tools rely on agents for their own shipped work. He wants a concrete number and needs to attribute it correctly.

The description of Alexi Robbins's Code with Claude session, "Giving coding agents their own computers: how Cursor built cloud agents," provides one. According to that description, Cursor's cloud agents, each running in its own isolated virtual machine, were behind more than 30% of Cursor's internal merged pull requests (PRs); the wording is "30%+ of Cursor's internal merged PRs." The figure concerns PRs that were merged inside Cursor itself, and it reflects the time the session was described. The reporter can attribute it to the session description and identify Robbins as Head of Engineering for Cursor's async agents.